# Code Review: The Parquet Loader in the Claude and MongoDB RAG Notebook

The Python function under review comes from the Claude Cookbook tutorial "How to build a RAG system using Claude and MongoDB" (March 6, 2024). It loads the news data for a retrieval-augmented generation (RAG) chatbot. The docstring is omitted here.

```python
from io import BytesIO
import pandas as pd
import requests

def download_and_combine_parquet_files(parquet_file_urls, hf_token):
    headers = {"Authorization": f"Bearer {hf_token}"}
    all_dataframes = []
    for parquet_file_url in parquet_file_urls:
        response = requests.get(parquet_file_url, headers=headers, timeout=60)
        if response.status_code == 200:
            parquet_bytes = BytesIO(response.content)
            df = pd.read_parquet(parquet_bytes)
            all_dataframes.append(df)
        else:
            print(
                f"Failed to download Parquet file from {parquet_file_url}: {response.status_code}"
            )
    if all_dataframes:
        combined_df = pd.concat(all_dataframes, ignore_index=True)
        return combined_df
    else:
        print("No dataframes to concatenate.")
        return None
```

**Signature.** `parquet_file_urls` is a list of URL strings, each pointing to a Parquet file with a sub-collection of the tech-news-embeddings dataset. `hf_token` is a Hugging Face authorization token, which can be created on or copied from the Hugging Face platform.

**Request.** The token travels as a bearer value in the `Authorization` header, and every GET request sets `timeout=60`.

**Parsing.** On status 200, the response bytes are wrapped in `BytesIO`, so `pd.read_parquet` treats them as an in-memory file. Any other status prints the URL and the code, and the loop continues.

**Merging.** `ignore_index=True` reindexes the combined DataFrame.

**Return value.** Callers should expect `None` when nothing downloaded; the function prints "No dataframes to concatenate." in that case.

**Dependencies.** The tabular work is done by `pandas`, the tutorial's library for data manipulation, processing and analysis. The tutorial also installs Hugging Face's `datasets` library, which offers pre-processed, ready-to-use datasets, but this function fetches its files with `requests`.